A trial protocol can specify whose data its safety analyses will cover, and one example is everyone who took at least one dose of the study intervention. The subset of participants chosen for this purpose is the Safety Analysis Dataset, described in Section 9.3 of the clinical trial protocol template included with Anthropic's clinical-trial-protocol skill in the GitHub repository anthropics/healthcare.